**Pausing thinking mode and auto-allowing a command**

Switching off thinking mode for the moment, from inside a Claude Code prompt, became possible in version 1.0.115 by typing `/t`. A separate change affected acceptEdits mode, which has a set of auto-allowed commands. In version 1.0.117, that set was extended to include `sed`.